A paired test over eval cases that fails to reach significance means a tuned Claude-powered app has not been shown to beat its baseline on the held-out test cases. Confidence intervals that overlap between baseline and winner lead to the same conclusion. In both situations `/claude-api hillclimb` calls the test delta within noise of zero, and its report says so directly and advises against merging. An honest account, with ideas for what more budget could try, serves the user better than a dressed-up small gain.